An empty dict lets a prompt through, and a dict with `"decision": "block"` plus a `"reason"` stops it before it reaches Claude. These are the return values of a prompt-screening callback in the Claude Agent SDK (Python). The text to inspect is at `input_data["prompt"]`. The second argument, `tool_use_id`, arrives as `None` and exists because the signature is uniform across hook types. The hook that uses this callback is `UserPromptSubmit`, whose block reason was not passed to the caller as of March 9, 2026.

```python
async def my_hook(input_data, tool_use_id, context):
    if not re.search(r"\$\d+", input_data["prompt"]):
        return {"decision": "block", "reason": "No dollar amount."}
    return {}
```